After a security scan, an engineering lead named Dana is looking at a long list of findings. Her team is small, and she wants to know which problems to tackle first and how to hand them to the coding agent her team uses.

For scans done with HawkScan, the StackHawk HawkScan plugin for Claude Code addresses this step. Its Claude marketplace listing states that it "transforms security findings into prioritized fix tasks for your coding agent." The output is a set of tasks, and those tasks are prioritized, which gives Dana an order to work in.

The same plugin handles the earlier steps as well: it generates `stackhawk.yml` configs and runs HawkScan scans via CLI or Docker. Dana can therefore run a scan inside Claude Code and have the plugin turn the resulting findings into fix tasks for her coding agent.